After a deploy fails, Claude can receive an account of what went wrong, who has to fix the problem and how it should be fixed. Claude is also able to read the build logs and the app logs. According to its listing in the Claude marketplace, the hosting plugin that supplies this information is Ample Computer.